# Troubleshooting: no `input_transformations` after moving a Claude harness to another platform

**Symptom.** A harness that replays Claude's `thinking` blocks reported dropped blocks on the Claude API. After a move to a cloud platform, responses carry no `input_transformations` field and the drop count reads zero.

**What the zero means.** `input_transformations` is the response field that reports what happened to replayed thinking. It appears only when the `thinking-binding-controls-2026-08-01` beta is active. If that name never arrives, blocks are dropped silently, so an empty report says nothing about whether the conversation history is clean.

**Check 1: where the name is sent.** A beta keeps the same name on every platform that accepts it, but the transport differs.

| Platform | Where beta names go |
|---|---|
| Claude API | `anthropic-beta` header |
| Claude Platform on AWS | `anthropic-beta` header |
| Microsoft Foundry | `anthropic-beta` header |
| Google Cloud | `anthropic-beta` header |
| Claude in Amazon Bedrock (`bedrock-mantle` endpoints) | `anthropic-beta` header |
| Amazon Bedrock InvokeModel API | `anthropic_beta` array in the request body |

InvokeModel does not read the names from a header. Its body needs one name per array element:

```json
{ "anthropic_beta": ["thinking-binding-controls-2026-08-01"] }
```

**Check 2: repeated headers.** Google Cloud reads only one `anthropic-beta` header and ignores the rest. A client that emits a header line per beta therefore loses names. Send a single header with commas between them:

```
anthropic-beta: thinking-binding-controls-2026-08-01,mid-conversation-tool-changes-2026-07-01
```

**Check 3: availability.** Not every platform accepts every beta. A correctly spelled name in the correct place still depends on the platform accepting it, so confirm support for each beta on the platform in use.